A trainer has five minutes to explain to nontechnical sales staff why giving an AI access to company systems differs from teaching it how the company works.

Anthropic's article "Extending Claude's capabilities with skills and MCP servers" (December 2025) offers a hardware store analogy. A customer wants to fix a broken cabinet, and the store stocks wood glue, clamps and replacement hinges. Knowing what to buy and how to use it is a separate problem. MCP, the Model Context Protocol that connects Claude to external systems, is like having access to the aisles. A skill is like the helpful employee who walks the customer through the repair, points to the right supplies and shows proper technique.

The article draws the practical point: without the context a skill provides, Claude has to guess what the user wants, while with a skill Claude can follow the user's playbook.